**Only Anthropic can reach the tunnel, so our server can skip caller checks, right?**

That's how I pitched the Claude Enterprise MCP tunnel to my team. Please confirm.

**Answer:** Keep the caller checks. Anthropic does restrict tunnel access, and that restriction stops callers on the internet. It leaves a gap, though: a system located between Anthropic and your proxy can send its own requests to the proxy despite the restriction. The tunnel's TLS session, which encrypts traffic from Anthropic to your proxy, protects payloads from being read or changed in transit, but it doesn't prove that a given request came from Anthropic. Because injected requests are possible, every MCP server behind the tunnel must authenticate its callers, and OAuth should be required on each one.